**Archived Claude projects and deletion**

An archived classic project in Claude can't be deleted while it remains archived. The option to delete it appears only after you unarchive it, which makes the project active again. To unarchive, find the project in the archived projects tab on the Projects page, click the three dots ("...") in the upper right corner, and select "Unarchive." You can then delete the project, which permanently removes it with its chats, files, and instructions.